**Existing emails survive a migration**

No data is deleted when a schema migration is applied to `database/emails.db`, the SQLite database of the email-agent demo in the anthropics/claude-agent-sdk-demos repository. After the migration that introduces the `imap_uid` column, for example, previously stored emails are still in the `emails` table and simply have `NULL` for that value. The term for this property of the demo's migrations is additive.